The Secrets `tunnel-setup`, `tunnel-ca` and `tunnel-tls` each serve one certificate option of a Claude Enterprise MCP tunnel on Kubernetes, and their keys differ.

| Secret | Certificate option | Keys |
| --- | --- | --- |
| `tunnel-setup` | Setup token | `setup-token` |
| `tunnel-ca` | Your own CA (certificate authority) | `ca.crt`, `ca.key` |
| `tunnel-tls` | Your own server certificate | `tls.crt`, `tls.key` |

Create the one for your option in the install's namespace. The setup steps call that namespace `mcp-tunnel`, and an install that you gave another name uses that name as its namespace.